One of a vineyard cooperative's harvest-planning servers is switched off for the winter. Meanwhile, a developer who accidentally attached his cellar-inventory tools to the harvest connection has moved them back and wants his leftover certificate removed without breaking anything in autumn.

On Claude Enterprise MCP tunnels, the check before revoking a certificate authority (CA) on the wrong tunnel is a fingerprint comparison. He prints the CA fingerprint of his corrected install and of every install on the wrong tunnel, including stopped ones such as the winter server, using each install's own name in place of `mcp-tunnel` where it differs. If another install there prints the same fingerprint, his CA stays on the wrong tunnel. Otherwise an Owner can revoke it there.

The comparison matters because requests fail immediately on any install whose CA is revoked. Research preview tunnels require release 3.0.0 or later.